# How to draft a SOX controls package in Claude Cowork

These steps produce a process narrative, a risk and control matrix (RCM) and a flowchart for one process, using Order-to-Cash as the example.

1. **Check for the Finance plugin, and move on if it is missing.** When an admin manages plugins and Finance isn't available to you yet, skip it. The prompt in step 4 works without the plugin.

2. **Collect the inputs.** Drag the files into one folder on your machine:

```text
Controls / Order-to-Cash
  walkthrough-notes-OTC.docx
  RCM-template.xlsx
  prior-year-narrative-OTC.pdf
  system-screenshots/
```

3. **Grant access.** In the Claude desktop app, give Claude access to the folder. Claude reads from it and writes the finished narrative, matrix and flowchart back into it. If several processes are due this cycle, create a project from the parent Controls folder, which keeps the template and house style attached.

4. **Send the prompt.**

```text
Here's how this process runs. Write the process narrative in our standard format, build the risk and control matrix mapping each risk to its control, owner, and frequency, and draw the flowchart. Flag any step where a control looks missing or a segregation of duties issue shows up.
```

You don't need to paste column names or headings. With the RCM template and last year's narrative in the folder, "our standard format" resolves to the columns and headings your team really uses.

5. **Optionally add a model document.** Drop an example you like into the folder, and Claude matches its structure and voice.